**If I hand `sessions.create` just my agent's ID, which version of the agent do I end up running? Python, Claude Managed Agents.**

You get the latest one. Agents in Claude Managed Agents (beta) are versioned resources, and an agent ID passed as a plain string creates the session with the newest agent version. The call needs two IDs, one for the agent and one for the environment, both of which you create beforehand:

```python
session = client.beta.sessions.create(
    agent=agent.id,
    environment_id=environment.id,
)
```

The parameter names aren't symmetrical: the agent ID goes in `agent`, while the environment ID goes in `environment_id`. To run a specific version, pass `agent` as an object with a `version` instead. On Amazon Bedrock, most standard session samples need changes.